**Q: I'm on Claude Opus 4.5 and heading to Claude Fable 5.2. Do I only do the "4.5 or earlier" steps?**

The extra steps for older Claude Opus models accumulate, so apply every group that includes your current model. For Claude Opus 4.5, that means the groups for 4.7 or earlier, 4.6 or earlier, and 4.5 or earlier.

The group for Claude Opus 4.7 or earlier has two items. First, remove any context-window beta header from your Messages API requests. Second, if your code rebuilds the conversation history to update instructions, send a mid-conversation system message instead. These extra steps come on top of the Claude Opus 4.8 and Claude Opus 5 migration steps for `claude-fable-5-2`.